When a Claude API workload returns JSON, a script that validates it and looks for required fields can score each output in a small cost eval. Code output can be scored by whether tests pass, known answers by a diff against golden copies, and other output by a person with a short rubric. The rule is to take the cheapest method that suits the workload. Only if none of these is available does the eval turn to a model-graded judge, which adds API spend of its own.